**Q: I'm new to this. When a Claude for Legal plugin builds a dashboard, how is the kind of chart supposed to be chosen? My data is sometimes issue lists and sometimes deadlines.**

The dashboard template in Anthropic's claude-for-legal repository offers three chart types, each matched to a kind of data:

- **Risk distribution** is a bar chart of counts by severity, used for findings, issues and flags.
- **Category breakdown** is a pie or stacked bar of counts by type, used for OSS (open-source software) licenses, contract types and matter categories.
- **Timeline** is a Gantt-lite chart or a sorted table with dates in order, used for renewal registers, deadline trackers and closing checklists.

Your issue lists call for a risk distribution, and your deadlines call for a timeline. A single dashboard never holds more than two charts.